Finding food, setting up a profile and reserving a visit at a participating pantry are things a person seeking help can do through one mobile app, which also supplies healthy recipes, nutrition guidance, health referrals and other assistance the person qualifies for. The app came out of a rebuild, done with Claude, of software that had served as a check-in system for pantries. According to Anthropic's case study, that software is Mid-Ohio Food Collective's FreshTrak.